**The access restriction setting in Claude Tag**

The access restriction setting is the admin control that decides who can hand Claude work in Slack channels under Claude Tag, the version of the `@Claude` app that replaces the earlier Claude in Slack. By default, a Slack user who never linked a claude.ai account can give Claude work in channels. With this setting, the admin either leaves that open or narrows it to members of the organization. A linked claude.ai account is still what powers a user's direct messages.